Private equity sponsors, along with the finance teams at their portfolio companies, are the clients named in one listing among the Claude Marketplace's service partners. The listing belongs to a financial consulting firm called Accordion, which the directory of partners on claude.com labels with the Select tier.